Schema-conforming inputs can be requested up front on the Claude API, in the tool definitions themselves. This matters when you are dealing with invalid tool calls, such as calls that omit a required parameter, and you want the inputs Claude passes to follow your schema. Put `strict: true` on each tool definition that needs this behavior. The feature that this setting turns on is called strict tool use.